A board member at a publishing house keeps reading about attackers who use AI. He asks the security chief whether defenders are bound to lose, and whether simply buying AI tools would even the odds.

Anthropic's position, stated in Michael Moore's December 18, 2026 article "Seven security projects for defenders to start now," was that it remained optimistic that AI will favor defense in the long run. The article attached a condition: how much agents can help depends on the data they can reach and how safely an organization can ship changes. The seven projects aim to improve both. They are observability, estate map, resilience, patching, security review, incident response, and post-quantum cryptography. The security chief can tell the board member that, in Anthropic's view, the benefit from agents rests on those two foundations of reachable data and safe changes.